The Claude Team plan, Anthropic's plan for groups that work with Claude in a shared workspace, was updated on January 28, 2026. Anthropic announced two pricing changes that day: it lowered prices, and it introduced an annual discount for premium seats, the higher-usage of the plan's two seat types. The company's stated aim was to make the plan more accessible for growing teams. Both changes were available as of the announcement.